Halfway through a feature, Nikolai gets paged and clicks the runbook's link to start Claude Code on a production problem. He assumes the session will be looking at `main`, but his folder is still on the feature branch.

That is how a Claude Code deep link behaves. The link, a `claude-cli://` URL such as the one below, picks a directory to start in and leaves Git alone:

```text
claude-cli://open?repo=acme/web-gateway
```

It does not change which branch is checked out, and the session opens in whatever state the resolved directory is currently in. If the investigation needs `main`, Nikolai has to switch branches himself. Any pre-filled prompt waits until he presses Enter, so he has time to do that first.